# Worked example: reviewing individual usage in Claude Code usage analytics

Priya is an Owner on a Team plan. Late in the month she clicks her name in the lower left corner, opens **Analytics > Claude Code**, and selects the **Usage** tab. She wants the individual usage view, which shows every member's email address and the lines of code each has accepted from Claude Code during the current month. She clicks **Export** to get the same information as a CSV.

**The top of the list.** Two engineers stand well above the rest. Priya treats them as likely power users and asks them to share their best practices with the wider team, which is one purpose of monitoring individual patterns.

**The bottom of the list.** Several members show very few accepted lines. Individual usage is also a way to notice people who could benefit from additional support, so Priya plans to ask each of them what help would be useful.

**The gap in the list.** A search for Tomás returns nothing, although he says he uses Claude Code. His absence is a different problem from a low number, and the recommended step is an update to the latest Claude Code release. The earliest release that works with usage analytics is version 2.0.28. Priya sends him the command for a manual update:

```bash
claude update
```

She did this review before month's end on purpose, because usage metrics cover the current calendar month and reset at the start of the next one.